The maintainer of a newsroom fact-checking agent wants to upgrade its older multi-agent setup without losing the research helper or the model that it asks for advice. Her first plan is to change one field at a time.

Claude Managed Agents (beta) calls for a single update when moving from the `coordinator` type to `multiagent_20261001`. She sets `type` to the new value, lists the callable agents in `subagents.predefined_agents` in the same form they have today, and sets `advisor`, the model consulted for guidance, with its model name:

```json
{
  "multiagent": {
    "type": "multiagent_20261001",
    "subagents": {
      "type": "enabled",
      "predefined_agents": [
        {"type": "agent", "id": "agent_01J8XkN5uT3vHpLqRfWdY2"}
      ]
    },
    "advisor": {"type": "enabled", "model": "claude-opus-5-6"}
  }
}
```

Everything goes in together because this update replaces the entire `multiagent` block. Since the example omits `workflows` and `subagents.inline_agents`, both end up enabled. The new type isn't available on Amazon Bedrock.